**Q: I assumed a registered bucket was ready to assign to a workspace right away. Is there a gate in between?**

Yes, there is a test. In the Claude Console, you can't select a customer's Enterprise Frontier Safeguards (EFS) bucket for a workspace until **Test setup** passes. Click it after your customer confirms that they ran the setup, and for Google Cloud Storage, wait 10 minutes first so that the grants take effect. If you closed the **Connect storage** dialog box in the meantime, click **Finish setup** beside the bucket, then click **Test setup**. Once the test passes, you can select the bucket for the workspace.